Take three pieces of software: a macOS app, a service on a host with no identity provider, and a tool that manages the company's organization. The first two run outside the developer's own computer and outside CI or a server with an identity provider, so the Claude API's other authentication methods apply to them. App Attest is meant for an iOS or macOS app, and a Developer API key is another of those methods. The third tool works through the Admin API or the Compliance API, and for that it uses Admin API keys and tokens.